**What syntax traps should I know before coding a browser toolset subclass in TypeScript?**

Two apply to the TypeScript SDK's browser toolset for Claude, which is in beta. The first concerns how you declare members, the browser actions you override on your `BetaAbstractBrowserToolset20260801` subclass. The SDK looks for them on the class prototype, so declare each one as a method. An arrow-function field isn't on the prototype, and the SDK won't find it there. That matters because a member your class doesn't implement is sent to the API as disabled.

The second is a name. The browser toolset has a member called `type`, and a TypeScript driver spells it `type_`, with a trailing underscore.